**Q: `user:write:admin` in Zoom: what does it unlock?**

It is one of Zoom's classic OAuth scopes, described as "View users information and manage users" in the scopes reference of the Zoom plugin for Claude, which lives in anthropics/knowledge-work-plugins. The reference associates 31 APIs with it, among them Create users, Delete a user, Update a user's password and Revoke a user's SSO token.

Those 31 are the same APIs listed for `user:write`, so the `:admin` version adds no extra API names. The two scopes carry different descriptions: `user:write` reads "View and manage your user information", while the admin scope refers to "users information" and managing users.